Claude Opus 5.5, running as a single agent at its default `medium` effort on the Claude API, became faster and cheaper on DRACO once its prompt gained a sentence saying time matters and a clock like `[elapsed 252s]`. DRACO has 100 deep-research tasks in 10 domains, graded by rubric from 0 to 100. The typical task (the median per-task ratio) took 47% less time and cost 60% less. Average cost went from $1.13 USD to $0.44 USD per task. The score dropped 4.1 points, with a 95% interval of 2.9 to 5.2 lower.